**"Group members" and "Everyone" in group visibility**

"Group members" and "Everyone" are the two audiences for each visibility setting on a Claude Enterprise group, the settings that cover discovering the group, sharing with it, and seeing its members. "Group members" grants the setting to people in that group, "Everyone" grants it to the whole organization, and leaving both unchecked keeps it off. The Visibility column in the groups list shows the current state. New settings can take a few minutes to appear in-app. Admin access is unaffected: Owners, Primary Owners, and custom roles with Identity & Access access always see every group.